A reviewer at a travel-booking company can list the files Anthropic sent about flagged chatbot conversations, but cannot open them or upload an answer. The cloud engineer granted S3 actions and forgot the encryption key.

In Enterprise Frontier Safeguards (beta), Anthropic's requests to investigate messages are Safety Cases, stored in your Case bucket. On Amazon S3, reading a prefix takes three permissions:

- `s3:GetObject` on the prefix
- `s3:ListBucket` on the bucket
- `kms:Decrypt` on the bucket's key

A reviewer who writes responses also needs `s3:PutObject` on `review-responses/*` and `kms:GenerateDataKey` on the key.

Limit `s3:ListBucket` to the prefix with an `s3:prefix` condition. Reviewers read message copies in `transcripts/flagged/`, and the rest of `transcripts/` can hold requests that don't lead to a Safety Case.